**The layout written by `claude plugin eval init`**

`claude plugin eval init` writes one directory per case under a Claude Code plugin's `evals/` folder, and new suites should follow the same layout:

```text
evals/
└── first-case/
    ├── prompt.md
    ├── graders/
    │   ├── criteria.md
    │   └── skill-fired.md
    └── case.yaml
```

In `prompt.md`, the frontmatter holds case fields and the body holds the prompt. Each `.md` file in `graders/` has its type and options in frontmatter and a rubric or pattern in the body. `case.yaml` is optional and serves only `context.*` fields.